Claude Platform on AWS is the Claude Code provider for customers who bought Claude through AWS Marketplace but call the Anthropic API, selected with `CLAUDE_CODE_USE_ANTHROPIC_AWS`. It lacks all features that require a Claude subscription, plus fast mode, Channels, GitHub Actions, the analytics dashboard, server-managed settings, and the `/design-sync` and `/import` commands. Unlike Amazon Bedrock, it offers web search, and it offers the Advisor in Claude Code v2.1.300 or later. The Advisor is deprecated and turns off starting in January 2027.